Two colleagues open the Security posture page in claude.ai and neither gets any results, yet only one has a button for bringing the page back. The page has been turned off, and both see the same message saying so. They differ in access: the colleague with the **Turn on** button is allowed to turn the page off and on, while the other is not. The message displayed to both of them, and to every member who can see the page, is **Security Center is off**.